**Q: We're about to ship an agent to production. A turn count feels like an indirect way to control spend. Can I limit an Agent SDK run by cost instead?**

Yes. The Claude Agent SDK has the option `max_budget_usd` / `maxBudgetUsd` (Python and TypeScript SDKs), which caps the agent loop's turns based on a spend threshold. A turn is one pass through the loop, in which Claude produces output and the SDK runs any tool calls in it. Setting a budget is a good default for production agents, because a loop without limits runs until Claude finishes on its own. The separate option `max_turns` / `maxTurns` caps the loop by the number of turns.